Every request replayed by `drop_block_probe.py`, the Claude API's preserved-thinking measurement script, has `prefix_mismatch_behavior` set along with the beta header `thinking-binding-controls-2026-08-01`. The API never returns a `thinking_mismatch_allowed` entry in `input_transformations` for a request that sets this field. If the probe nevertheless receives one, it concludes that the field was stripped on the way to the API, marks that turn as not evaluated, and reports the run as inconclusive.

```text
python3 shared/preserved-thinking-migration/drop_block_probe.py captures/ --yes --json probe.json
```